**`MessageCreateParams::new` has no slot for a system prompt. Where do the optional fields go?**

Every optional field in Anthropic's beta Rust SDK for the Claude API has a setter named after the field. The constructor covers the model, messages and `max_tokens`, and you chain the rest:

```rust
let params = MessageCreateParams::new(
    "claude-opus-5-6",
    [MessageParam::user("Explain ownership in Rust.")],
    16000,
)
.system("Be brief.");
```

Elsewhere in the SDK you'll meet types with several required fields, and those offer `builder()` to start and `build()` to finish. Writing the value out with braces as a struct literal isn't an alternative for the SDK's types, because the compiler rejects it.